A spreadsheet kept by a sports analytics developer has one true-or-false column recording whether each Claude API feature fits her organization's data arrangement. She marked effort as true and considers it settled for every model, including Claude Opus 5.6.

Anthropic's feature eligibility tables carry more detail than that. They rate features for three arrangements: legacy zero data retention (Legacy ZDR), Enterprise Frontier Safeguards ZDR (EFS ZDR, in beta) and HIPAA readiness. Each rating is one of three values: "Yes", "Yes (qualified)" or "No".

"Yes" means that the feature is fully eligible, with a condition for Legacy ZDR. There it applies to a Covered Model only if the organization qualifies to use that model under Legacy ZDR. Effort (`/v1/messages` with `effort`) is rated "Yes", but her spreadsheet also needs to record whether her organization qualifies for Claude Opus 5.6.